The Anthropic SDK's OpenTelemetry tracing, known as SDK tracing, is the option on Claude Platform that shows client-side work. Three kinds of activity depend on it: client tools that the tool runner executes, tools in a self-hosted sandbox, and other requests sent from the SDK, file uploads being one example. API tracing, which comes from the Claude API, shows none of the three when it is used alone. They do appear when both kinds of tracing are set up together.